**What Path B shares with the C2 build**

Path B, the route in the `rfq-to-quote` skill (Anthropic's Claude for Manufacturing plugin) that adapts a different part's model, reuses much of C2, the normal build from a customer's drawing. Stock, datums, setups and operations, questions for the estimator and cost-down ideas are all handled exactly as in C2. Even though the geometry starts from an older model, each feature and tolerance on the estimate is read from the customer's drawing and cites the view and zone where it appears. The prior part's own drawing contributes nothing to the estimate.